**Q: Long-time vim user, two gripes about the Claude Code prompt: I want my key bindings, and I don't want emoji popping up when I type colons. Fixable?**

Both are fixable, each with its own setting. `editorMode` lets you use vim key bindings in the Claude Code input prompt. `emojiCompletionEnabled` lets you turn off the `:shortcode:` emoji suggestions and replacement in the prompt input, which covers the suggestions you see as well as the swapping of a shortcode for an emoji.

Either key can go in any settings file: your user file `~/.claude/settings.json`, a project's `.claude/settings.json`, `.claude/settings.local.json`, or managed settings from your organization.